An ideal SKILL.md body for a Claude Code plugin skill runs 1,500-2,000 words, with a ceiling below 5,000. Going past 3,000 words with no `references/` folder is listed as something not to do. The body should be written in imperative/infinitive form, detail belongs in `references/`, examples must be complete and work, and scripts need to be executable and documented. These content checks, along with the 3,000-word warning, come from the skill-development skill in Anthropic's plugin-dev toolkit.